**Auditing the Smart Reports attribution setting**

A Smart Report in Claude is an aggregate analysis of an organization's usage over a date range, and one organization setting controls whether reports can be opened with findings attributed to individual, identified members. Off blocks that rendering for all members. Each time an organization admin writes this setting, the Compliance API's activity feed (`GET /v1/compliance/activities`) logs `claude_insights_attribution_setting_updated`. A record does not prove a change: writing the existing value is logged too, and the record's two values then match.